**Q: I administer Claude for our company. My understanding is that I can switch Claude Code artifacts on or off for the whole org and limit them by role. Correct, and is there anything else?**

Correct on both counts. For artifacts, the shareable web pages that Claude Code builds from a session's work, admins manage access with an org-level toggle and with role-based scoping. Anthropic's June 2026 announcement lists two further controls. Admins can set retention policies for artifacts, and they get org-wide visibility through the compliance API.